Machine-fault reports at a laundromat chain go through a PHP handler that decodes Claude's reply straight away. The maintainer wants a clear failure message if the text it expects is ever missing, rather than a confusing error further down.

With structured outputs, where Claude's reply follows a JSON schema sent in the request, the Claude PHP SDK delivers the JSON in a text block within `$message->content`. A single expression can both locate that block and stop when there is none. `array_find()` tests each block with `instanceof \Anthropic\Messages\TextBlock`, and `?? throw` raises an exception when nothing matches.

```php
$textBlock = array_find($message->content, static fn ($block): bool => $block instanceof \Anthropic\Messages\TextBlock)
    ?? throw new \RuntimeException('Expected a text block in the response.');
$report = json_decode($textBlock->text, associative: true);
```

Because the check comes first, `json_decode()` runs only once a text block has been found. `$message` is the value returned by `$client->messages->create()`.